**Q: Multi-part ad via the `quickdesign` CLI. How do you keep the same voice across clips?**

Reuse the first clip's audio as a reference. The `quickdesign` skill, whose default video model is `seedance-2.0-r2v`, has Claude follow three steps for a multi-segment video:

1. Generate Segment 1 first.
2. Extract its audio with ffmpeg, using these options:

```
ffmpeg -vn -acodec libmp3lame
```

3. Pass the resulting mp3 as `--reference-audio` to Segments 2 through N.

Order matters because the later segments need the mp3 that comes out of Segment 1. The skill warns that without this procedure, every segment picks a different voice. Voice continuity through `--reference-audio` is also one of the reasons the skill defaults to R2V (reference-to-video).